To get a file that Claude should not trust into a conversation as tool output, a developer has two routes. One is to instruct Claude to fetch it with a tool and leave the contents out of that instruction. The other is to write the call yourself following the next user message, never removing it later, and to repeat it under a fresh `id` whenever the file changes. That call is an `assistant` message with a `tool_use` block for a declared file-reading tool, immediately answered by a `user` message whose `tool_result` carries the matching `tool_use_id`.